Seven tool names appear in the Claude marketplace entry for one translation management plugin. Two contain the word "execute": `smartling_execute_read_only_tool` and `smartling_execute_write_tool`. Another two mention skills: `smartling_list_skills` and `smartling_load_skill`. The remaining three are `smartling_get_tools_definition`, `smartling_list_tools` and `smartling_search_tools`. Together they make up the listed tools of the Smartling MCP server, which connects an AI assistant to Smartling's translation and localization features.